**How can I tell from telemetry that a Claude Code session actually picked up our Enterprise Admin Console settings?**

Look in your OpenTelemetry collector for the log event `claude_code.managed_settings_resolved`, and check two of its attributes. `managed_settings.trigger` should be `startup`, and `managed_settings.sources` should include `remote`. An event that meets both conditions shows that Claude Code received your console settings. Receiving the settings and loading a hook are reported separately, so this event alone doesn't confirm that your hook is in place. For that, look for a `claude_code.hook_registered` event in the same `session.id`. These events reach your collector after you fill in **OTLP endpoint** on the console's **Telemetry & updates** page.